**Prerequisites of srt-proxy's `--parent-proxy` flag**

`--parent-proxy`, the `srt-proxy` flag in Anthropic Sandbox Runtime that sends allowed requests through an upstream proxy, has two start-up conditions. It needs `--ca-fd`, the descriptor carrying the TLS-termination CA; without it every request would be refused, so the proxy does not start. On Bun it also needs version 1.4.4 or later. For a compiled executable, the version that counts is the Bun that built it. Under an older Bun, `srt-proxy` refuses to start with this flag and exits with code 2.